A `.xls` spreadsheet attached to an unblocked email goes unchecked for blocked Microsoft Purview labels in Claude for Outlook, and so do `.doc` and `.ppt` attachments. Claude for Excel, PowerPoint, and Word handle old formats another way: while the organization blocks at least one label, Office 97-2003 files cannot be attached there. The Outlook behavior is a gap in sensitivity label blocking, which Enterprise plans provide for members signed in with a Claude organization account.